Hive sensors at a beekeeping co-op report weight and temperature, and an agent on `claude-opus-5-6` queries them through a tool dozens of times per inspection. The developer has been slicing the oldest readings off the message array by hand and would rather have the Claude API drop them.

Context editing does this job. Its tool result clearing strategy, `clear_tool_uses_20250919`, runs on the server and removes old tool results before the prompt reaches Claude. The request goes to `/v1/messages` with `context_management`, and it has one more requirement: it must carry the beta header `context-management-2025-06-27`.

The header is needed because context editing is in beta on every model. Moving the hive agent from `claude-opus-5-6` to `claude-sonnet-5-6` or `claude-haiku-5-5` would not change that, so the header belongs on every request that uses context editing.